One step fetches GitHub's login token, another runs a script that asks Claude to tag listings for a vintage-clothing marketplace. The developer cannot see how the token gets from the first step to the second and is about to pass it as a command-line argument.

With Workload Identity Federation (WIF), which exchanges GitHub's OIDC identity token (a JSON Web Token, or JWT) for an Anthropic access token, a file does the handoff. The GitHub Actions job names its path in `ANTHROPIC_IDENTITY_TOKEN_FILE`, next to the other federation environment variables:

```yaml
env:
  ANTHROPIC_IDENTITY_TOKEN_FILE: /tmp/gha-jwt
```

The fetch step writes the JWT to that path. An Anthropic SDK client created without credentials, such as `anthropic.Anthropic()` in Python, reads the file and performs the exchange on its first request. The SDK reads the file again at every refresh, so a newer JWT written to the same path is picked up then.